Raw file contents, Bash output and the results of WebFetch, WebSearch and MCP tools can be recorded in Claude Code's OpenTelemetry traces. They appear in a `tool.output` span event on the `claude_code.tool` span, with every attribute cut at the content limit (60 KB unless changed). This logging is off until you set `OTEL_LOG_TOOL_CONTENT=1`. A second route exists through `new_context`, which is gated differently from span to span, so backend filtering or redaction should account for it too.